# Worked example: a personal alerts digest with Claude Tag

Priya wants a recurring summary of the public Slack channel #alerts from Claude Tag, which is Claude in Slack. A teammate should be able to pick up her follow-ups when she is away.

**She creates a channel with two members, herself and Claude.** It works as a team channel does: it uses connections set by an admin, it builds channel memory, and the organization is billed. Only Priya sees it until she invites someone.

**She adds Claude to #alerts.** Without membership in a public channel, Claude gets only what search finds there, not the full history. From inside #alerts she runs `/invite @Claude`.

**She sets up the standing work in her own channel.** A routine belongs to a channel, so it is created where it should post:

```text
@Claude every 6 hours, check #alerts and post one line per item: 🔴 needs a person, 🟡 watch, 🟢 fine. Skip 🟢 unless something changed.
```

**She asks Claude to look at a related GitHub repository, and Claude says it can't reach it.** The probable explanation is that her new channel wasn't granted that access. The same limit would apply to her routine, because a routine runs with the connections of the channel it lives in. Connections are set by an admin, so she takes the request to one.

**She records a standing rule.** Priya wants replies in this channel kept short, and she wants that rule to win over anything in channel memory. She opens the Configure page from the link in the footer of a Claude reply and writes it in the **Channel instructions** field. Channel members can edit that field unless an admin has restricted it.